**`Budget limit reached` when spawning a subagent**

If a Claude Agent SDK agent tries to start a subagent and gets `Budget limit reached`, total spend, which includes subagent spend, has hit the configured cap. At that point Claude Code also halts background subagents that haven't finished. This enforcement needs Claude Code v2.1.217 or a newer version. The setting behind it is the budget option, named `maxBudgetUsd` in the TypeScript SDK and `max_budget_usd` in the Python SDK.